Accedia is a European company that does AI and custom software development, founded in 2012. The Claude Marketplace lists it as a service partner at the Select tier. In its own description, Accedia says it has established itself as a trusted technology partner for clients across 20 countries on 5 continents.